**Self-test: five questions on operating Agent Skills through the Claude API**

Agent Skills package instructions, scripts and resources for Claude. The Skills API is out of beta, and its former beta header was `skills-2025-10-02`. Answer each question before reading on.

**1. A Messages request references the Anthropic Skill `xlsx`. Which values can `version` hold?**
A version ID, `latest`, or the catalog version. The catalog version is an option for Anthropic Skills only. An epoch-microsecond version saved under the beta should be replaced by the version's `id` or by `latest`.

**2. Under the beta, you deleted every version of a custom Skill. What do you see after dropping the header?**
List responses omit the Skill, and `GET /v1/skills/{skill_id}` returns a 400 error, since there is no current version to return. Uploading a version ends that state. Deleting the Skill is also still possible.

**3. In TypeScript SDK 0.122.0, what does the type `BetaSkill` describe?**
The Skill resource itself. The Skill reference inside a container in the beta Messages types was renamed from `BetaSkill` to `BetaContainerSkill`, and it keeps the fields `type`, `skill_id` and `version`. The non-beta types use the matching pair `Skill` and `ContainerSkill`.

**4. Your deployment runs on Claude Platform on AWS. What do you turn on to audit Skills API requests?**
AWS CloudTrail data events, which are the cloud provider's logs for that platform.

**5. An organization has a Zero Data Retention (ZDR) arrangement. Does it extend to Skills?**
No. ZDR arrangements do not cover Agent Skills, and Anthropic's standard data retention policy governs both the Skill definitions and the execution data.